**The `org_uuid` condition and its companion `compartment_uuid`**

`org_uuid` is a condition in the policy of an AWS KMS key used as an Anthropic customer-managed encryption key (CMEK). It must list your Anthropic organization ID in UUID form, with the `org_` prefix left off. A wrong value makes verification fail. The related `compartment_uuid` condition identifies workspaces: where the policy has one, it must list the compartment ID of each workspace the key is attached to, and a missing workspace also fails verification.